**Q: Sandstone connector for Claude: what's it for?**

Its tagline on the Claude marketplace is "Find and manage legal requests." Sandstone is a system for legal departments, and the connector brings its context into Claude. A user can search past matters and agreements, pull up the history behind a request, and create or update work without leaving the conversation. Someone picking up a request, for instance, could ask Claude for its history and for related past agreements in the same chat. Sandstone's listing sums up the aim this way: "Every piece of past work becomes precedent, not an archive." Creating or updating work depends on the user allowing it when connecting.